**Q: Can I run a Cowork task in an incognito chat? The Cowork option vanished when I switched incognito on.**

No. Claude Cowork, where you describe an outcome and Claude works through the steps to reach it, isn't available in an incognito chat. On accounts whose message box normally shows **Chat** and **Cowork** as separate options (the legacy setup), both options are hidden for as long as incognito is on. Turn off incognito to bring them back, then select **Cowork**, describe the outcome you want in everyday language, and send the message to start the session.